A camping-gear rental service is repairing the Kubernetes install that lets Claude see tent availability. Its developer has a new setup token and can't remember whether a Secret from the first install is still around.

It doesn't matter. On Helm, when a Claude Enterprise MCP tunnel's ID is corrected and setup created the certificate authority, the setup token for the correct tunnel goes in a Secret with the fixed name `tunnel-setup`. The first line below deletes any old copy, and `--ignore-not-found` covers the case where none exists:

```bash
kubectl -n mcp-tunnel delete secret tunnel-setup --ignore-not-found
(
  printf 'Setup token: '; read -rs TOKEN; echo
  [ -n "$TOKEN" ] && printf %s "$TOKEN" |
    kubectl -n mcp-tunnel create secret generic tunnel-setup \
      --from-file=setup-token=/dev/stdin
)
```

The developer pastes the token at the prompt, and `kubectl` confirms with `secret/tunnel-setup created`. An install under another name uses that name in place of `mcp-tunnel`.